Writing the tool loop by hand in Go means describing each tool to the Claude API, finding out why every response stopped, running the requested tools, and sending their output back. The SDK names behind those steps are `ToolParam` for definitions, `StopReason` for the check, and `tool_result` blocks for the output. One caution concerns async tools: the beta tool runner lacks support for them, and the standard hand-written loop is the wrong template too, so their manual loop follows the async-tools pattern. One such stop check:

```go
if resp.StopReason == anthropic.StopReasonPauseTurn {
    // re-send to continue
}
```